**Adding `CLAUDE.md` or a workflow file to a /ship pull request**

A `CLAUDE.md` file or a GitHub Actions workflow may be missing from the commit that Claude Code's `/ship` makes when it opens a pull request. You add such a file by hand: once the pull request exists, commit it on that pull request's branch, then run `git push origin <branch>` in your shell. `/ship` tells you which file it left out with the words `Not in the commit:` followed by the file.